**`thread_fingerprint_mismatch`: meaning, and how do I find the culprit?**

It is a 400 error code from the Claude API's message threads beta. A request in the thread sent a fixed field whose value differs from the one on the create request. Read the error message first, because it names the fields that differ. The fixed fields are:

- `model`
- `tool_choice`
- `thinking`
- `mcp_servers`, apart from each server's authorization token
- `context_management`
- `output_config`
- the `skills` in `container`
- the top-level `cache_control`
- the set of betas in the `anthropic-beta` header

If the difference was accidental, send the create request's values. If you meant to change the field, start a new thread by sending the full conversation in a create request with the new values.